**Does `mcpScheduledTaskApprovalLifetimeDays` expire every approval a user has given?**

I set it in Claude Desktop on 3P and assumed everything now resets.

**Answer:** No. The key (Claude Desktop 2.7032.0 or later) limits standing MCP tool approvals on scheduled tasks and a Claude-tab scheduled task's approval to delete files in a folder. Folder access, browser, and other built-in tool approvals never expire. Neither do the account-wide **Always allow** and **Allow for all tasks** grants in the Claude tab, which `mcpPersistentAlwaysAllowEnabled` affects instead.

One interaction exists: while the lifetime key is set, scheduled runs don't use an **Allow for all tasks** approval for a plugin's own server or for a write tool of the built-in Microsoft 365 connector. Allow rules in Claude Code's own settings files also fall outside the time limit.